**`/employment-legal:matter-workspace switch <slug>`**

The `switch` subcommand sets the active matter in the employment-legal plugin of Anthropic's claude-for-legal repository. A slug is the matter's lowercase, hyphenated folder name. Claude is instructed to take three steps. First, it confirms that `matters/<slug>/matter.md` exists, and offers `/employment-legal:matter-workspace new <slug>` when it does not. Second, it edits a line in the practice-level CLAUDE.md, the plugin's practice profile, so that it reads:

```
Active matter: <slug>
```

Third, it displays the matter.md summary so the user can check that the right matter is now selected.